"We're on Bedrock, so it's supported, right?" writes a contractor who is porting a golf-tournament handicap calculator. The calculator gives Claude Opus 4.5 a token allowance to reason through scorecards before answering.

"Bedrock" is not specific enough, because there are two variants with different model lists. The allowance is extended thinking, the deprecated Messages API setting `thinking.type: "enabled"` with `budget_tokens`.

- **Amazon Bedrock** lists one model for it, Claude Haiku 4.5, as available.
- **Amazon Bedrock (bedrock-runtime)** lists Claude Opus 4.5 and Claude Haiku 4.5 as available, and Claude Opus 4.6 and Claude Sonnet 4.6 as deprecated.

To keep Claude Opus 4.5 with a budget, the contractor needs the bedrock-runtime variant. On the other variant, the listed model for a budgeted request is Claude Haiku 4.5. Moving to Claude 4.7 or later with the budget still attached would produce a 400 error.